One codebase serves a hotel concierge bot to two chains: one through the Claude API, the other through Claude Models on Google Cloud (Anthropic managed). Guest conversations grow long, and the team wants a single way to shorten them in both deployments.

The bot uses message threads, the beta that keeps a conversation on the server (header `message-threads-2026-08-12`). Writing the summary in your own code is the approach that works on every model and platform that supports threads, and it needs no extra beta header. Because a thread is append-only, the summary goes into a new thread:

1. Produce the summary in your code.
2. Send it as an ordinary message in `messages`, together with `system` and `tools`.
3. Mark the request as a create request, then continue from the new response `id`.

```json
"thread": {"type": "create"}
```